Rebuilding a request that was refused in a Claude Message Batch (Messages API requests run asynchronously) takes information that the results do not hold, namely the original request. An application therefore needs its own record of what it sent, plus a key that also appears in the results. In Python, the record can be a dict:

```python
prompts = {"question-1": "How do I prevent buffer overflows in C?"}
original_prompt = prompts[entry.custom_id]
```

Here `entry` is one result entry from the Anthropic Python SDK, and the shared key is its `custom_id`.